**Acting on one workspace member in the Claude API**

Retrieving, updating or deleting one particular member of a workspace starts from that member's address in the Claude API's beta organization endpoints, which adds a `{user_id}` after `members`:

```
/v1/organizations/workspaces/{workspace_id}/members/{user_id}
```

The method selects the action. A `DELETE` request is Delete Workspace Member, a `POST` request is Update Workspace Member, and a `GET` request is Get Workspace Member.